**SDK helpers for Resumable Messages**

Resumable Messages (beta), which continues a paused Claude turn in later requests, can be handled automatically by the Anthropic SDKs. The helper is passed when the client is created, with a limit on the resuming requests of each turn.

| SDK | Helper |
|---|---|
| Python | `BetaAutoResumeMiddleware` |
| TypeScript | `betaAutoResumeMiddleware()` |
| C# | `BetaAutoResumeHandler` |
| Go | `betaresumption.WithResumes()` |
| Java | `BetaAutoResumeInterceptor` |
| Rust | `beta_max_resumes()` |